**Relayed text in `user` messages: two rules**

Relayed text is outside content that a Claude API application forwards to Claude in a `user` message. When async tool calls may be running, two rules apply to it. The application's code should say where the text came from, and it should not send the text as a `user` message on its own. The rules exist because Claude sometimes treats such text as the result of a running call.